Four kinds of movement in a Shopify store's orders can warn of trouble before reviews do: first-time buyers who never returned (as a share of the period examined), a growing number of partial or split shipments, refunds that repeat on a single product or date range, and fulfillment times that creep upward. For fulfillment time, the current window is set against the previous one and both figures are given. Claude is pointed to these patterns by the review-reputation skill of Anthropic's Small Business plugin.